**What a reply to a personal data request needs before drafting**

Answering someone who asks for access to, deletion, correction or portability of their data, or who opts out, depends on facts that a template cannot supply: who is asking and how to reach them, which kind of request it is, which data it covers, whether GDPR, CCPA, CPRA or another regulation applies, and when the response is due. Claude is instructed to ask the user for these five things in Gather Specific Details, the fourth step of the `/legal-response` skill in Anthropic's Legal Productivity Plugin (repository anthropics/knowledge-work-plugins). The skill assists with legal workflows and does not provide legal advice.